A support engineer is writing up a bug for his team in chat. He has a customer's sentence to quote, a tool name to set apart from the prose, a block of output, and steps in order. The slack-messaging skill, in the partner-built Slack plugin of anthropics/knowledge-work-plugins, gives the forms in mrkdwn, the markup syntax Slack uses in place of standard Markdown:

````
`code`
```code```
> text
- item
• item
1. item
````

Single backticks mark inline code, and triple backticks mark a code block. An angle bracket at the start of a line makes a quote. A bulleted list takes either a dash or the bullet character, and a numbered list takes a number followed by a period. He puts the customer's sentence after `>`, the output between triple backticks, and starts the steps with `1.`.